# Briefing for a nonprofit director: questions about the grant-rfp-writer skill

These answers cover the grant-rfp-writer skill in Anthropic's small-business plugin, as described in the skill's gotchas file.

**Why does the skill require my approval when the deadline is close?**
The file treats a submission as a binding commitment with certifications attached. It obligates your organization on delivery, pricing and reporting, and there is no editing it after the portal closes. Uploading a finished package merely because time is short is listed as a failure mode.

**What is Claude told to show me first?**
An exact statement of what is being sent, who receives it, when it is due, and what it commits your organization to, the reporting burden after a win included. The instruction is to wait for your yes, then submit with enough margin that deadline-day traffic on the portal is not a risk.

**Why was I asked about cash flow before any drafting started?**
The go/no-go, which is the skill's decision on whether to bid, includes a specific cash-flow question for reimbursement-basis awards, where you pay costs and are repaid later. The skill's stated reason is that small nonprofits that won such awards have been broken by floating six months of costs.

**What is at stake if we miss a report after winning?**
According to the file, a missed grant report can cost you the next award, and in some cases the current award is clawed back. It describes neglect of post-award obligations as a more common failure than losing the bid, one that arises because submission feels like the end of the work.